Automatic payment retries, repeated sends and similar feedback loops are the cases named in one Claude marketplace skill's description, which says to load the skill before any of them is enabled. That instruction belongs to `what-if-the-stress-tester-built-this`, the skill included in the plugin "What If the Stress-Tester Built This" from Lex of SigmaStudioz.